SEP-2243, MCP's HTTP header proposal for the Streamable HTTP transport (created 2026-02-04), lists implementation requirements for SDKs on each side. Server SDKs provide a mechanism, such as an attribute or a decorator, for marking tool parameters with `x-mcp-header`, the annotation that maps a parameter to an `Mcp-Param-` header. Client SDKs implement the client behavior for extracting header values and encoding them. The SEP is Final and kept as a historical record, with the current specification holding authoritative requirements.